A backend developer at a small logistics company has asked the Claude Security plugin for Claude Code to suggest fixes for the findings from a scan. Before reviewing anything, she wants to know which part of the output an agent wrote and which part a program produced.

The fix job's output has two halves. The first is a working record called `patches.json`, which an agent called the Security Lead writes by hand, with one entry for each selected finding. The second half is the products, such as the `F<n>.patch` files and the notes beside them. A script named `patch_artifacts.py` renders those products from two inputs: the working record and the raw diffs that git wrote. The decisions and wording she reads therefore originate in the Security Lead's record, while the files she opens are the script's output.